**Q: Found my best model and effort level on the Claude API. Now what?**

Hold that setting fixed and test the other cost levers on top of it. The Claude Cookbook's "Cost Optimization on the Claude API" notebook (August 9, 2026) takes its frontier configuration, meaning the cheapest one with the top pass rate (Sonnet, medium effort, cached), and adds levers from four groups: prompt caching, input token management, agent-loop efficiency and output token management. It reruns the eval to measure what each does to cost and pass rate.

The reruns showed real differences on its claims task. An explicit system cache breakpoint kept 10/10 and cut cost from about $500 to $223–$228 per 10k tasks. Moving the manual into a `read_manual` tool cost $207–$210 but scored 9/10.